**Claude Security: An Introduction**

Claude Security is an Anthropic product for finding and fixing vulnerabilities in software. It works in three stages. It scans a codebase with the model Claude Mythos 5.1, it validates what the scan finds, and it suggests patches, which the team then reviews and approves. The product is available in public beta for Claude Enterprise. Anthropic describes it as built for security teams and as used by Anthropic itself.

The method, in Anthropic's account, resembles the work of a skilled security researcher. Claude Security scans code in parallel and reasons about it in context. It traces data flows, meaning the paths that data takes as it moves through a program, and it follows those paths across files. Anthropic says this lets it identify complex vulnerability patterns made of several components, which traditional scanners might not detect.

The product's focus is on high-severity vulnerabilities. Anthropic names four kinds among them:

- memory corruption
- injection flaws
- authentication bypasses
- complex logic errors that pattern-matching tools typically miss

Method and focus are connected. Some vulnerabilities depend on context, so finding them requires understanding code spread over multiple files. Anthropic says Claude Security is particularly effective at finding vulnerabilities of this kind, and tracing data across files is one of the abilities it credits the product with.